**Keeping Claude inside the company's own projects**

Grace, a cloud architect at a manufacturer, assumed Claude could touch only her company's Google Cloud projects. A colleague asks what happens if an outside project grants Claude's identity a role.

By default, Claude Tag's Google Cloud identity can reach a resource in any project that grants it access, including a project outside your Google Cloud organization. A Principal Access Boundary policy limits that reach: it is a Google Cloud policy that lists your organization, folders, or projects. After Grace binds it, Google Cloud blocks covered permissions on resources that none of the identity's policies include, whatever roles those resources grant. Covered permissions are only those Google lists for the policy's enforcement version.

The policy is optional. A consultancy whose Claude should work in client organizations would skip it.